Everything at Malik's company goes out through a corporate proxy, so he added the Ubuntu update servers to the proxy's allowlist and to the `allowedEgressHosts` key. The perimeter firewall still logs blocked attempts coming straight from laptops that run Claude Desktop on third-party (3P).

Neither setting governs this traffic. The virtual machine that runs the shell commands of tasks checks `archive.ubuntu.com` and `security.ubuntu.com` on x64 devices, or `ports.ubuntu.com` on Arm devices, for operating system security updates. These requests connect directly from the device. They don't use the configured proxy, and `allowedEgressHosts`, the key that controls what the agent's web-fetch and shell tools can reach, doesn't limit them.

To let the updates through, Malik allows direct connections to those hosts on the perimeter firewall: HTTPS on port 443, or HTTP on port 80 before Claude Desktop 19.9903.0.